**Q: Our Claude Console organization already has zero data retention. We're adding Microsoft Foundry as a second way to call Claude. We're covered there automatically, correct?**

That's not how it works. The data retention settings on a Claude Console organization have no effect on calls to Claude made through Microsoft Foundry, and this holds for any kind of zero data retention (ZDR).

Foundry calls follow the retention settings that Anthropic configures for the Azure subscription involved. Legacy zero data retention (Legacy ZDR) stays off on Foundry unless Anthropic has enabled it for that particular subscription. To learn what your subscription's settings are, or to request Legacy ZDR for it, contact your Anthropic account team or your Microsoft seller.